**Quick Entry keys in Claude Desktop on 3P**

`quickEntryDefaultShortcut`, `quickEntryScreenshotsEnabled` and `quickEntryFileSharingEnabled` manage Quick Entry in Claude Desktop on 3P (third-party). The first is named Default Quick Entry shortcut in the app. The second is "Allow screenshots of the screen and other apps", and the third is "Allow sharing files open in other apps". They are Capabilities keys, and each also works with Admin Console deployments.